# How to Read and Change a Claude Tag Bundle's Plugins and Repositories (Python SDK, Beta)

These steps use beta methods of the Anthropic Python SDK under `client.beta.organization.claude_tag.bundles`. They need an SDK `client` and the `bundle_id` of the Claude Tag bundle.

**1. Read the plugins.** Call `plugins.retrieve` with the bundle ID. The SDK sends GET `/v1/organizations/claude_tag/bundles/{bundle_id}/plugins` and hands back a `BetaClaudeTagBundlePlugins` object.

**2. Read the repositories.** `repositories.retrieve` works the same way against GET `/v1/organizations/claude_tag/bundles/{bundle_id}/repositories`, and its result is a `BetaClaudeTagBundleRepositories` object.

```python
def read_bundle(client, bundle_id):
    bundles = client.beta.organization.claude_tag.bundles
    plugins = bundles.plugins.retrieve(bundle_id)
    repositories = bundles.repositories.retrieve(bundle_id)
    return plugins, repositories
```

**3. Send changes.** Each sub-resource has an `update` method that takes the bundle ID followed by request parameters. The request is a POST to the path that `retrieve` reads from, and the return type matches that of `retrieve`.

```python
def change_plugins(client, bundle_id, **params):
    # POST .../{bundle_id}/plugins -> BetaClaudeTagBundlePlugins
    return client.beta.organization.claude_tag.bundles.plugins.update(
        bundle_id, **params
    )


def change_repositories(client, bundle_id, **params):
    # POST .../{bundle_id}/repositories -> BetaClaudeTagBundleRepositories
    return client.beta.organization.claude_tag.bundles.repositories.update(
        bundle_id, **params
    )
```

**What to avoid.** Do not look for `create`, `list` or `delete` on `plugins` or `repositories`, because neither sub-resource has them. There is also no per-item ID to pass: `bundle_id` is the only identifier in the signatures and in the paths. To see a bundle's plugins, call `retrieve` where a collection would use `list`. To alter them, call `update`, which is the only method on `plugins` that writes. The same two choices apply to repositories.